Fatima, who manages Claude at a university department on an Enterprise plan, has learned that a lab coordinator holds more access than intended. She opened "View effective role" from the member's "⋮" menu and is looking for a switch to turn things off.

That modal has no such switch, because it is read-only. It lists the member's assigned custom roles and has three tabs. Capabilities shows each capability with a "Granted by [role name]" label. Permissions shows each admin area with its effective level (No access, Can view, or Can manage) and the role that grants it. Connectors shows each connector's effective permission level and its granting role.

Fatima uses those labels to find the role responsible. To change what the coordinator can do, she edits the roles assigned to the coordinator's groups in Organization settings > Roles, which affects everyone in those groups.